Growers use an orchard advice app whose lookup tool fetches pruning and spraying guides. The developer wants each lookup to carry a remark such as "written for the northern growing region", but appending it after the guides gets the request refused.

On the Claude Messages API, a `tool_result` that contains `search_result` blocks (citable passages with a source and title) can contain nothing else, and a separate `text` block there returns a validation error. The remark belongs inside one search result's `content` array, as an extra text block:

```json
{
  "type": "search_result",
  "source": "https://orchard.example.com/apple-pruning",
  "title": "Apple Pruning Guide",
  "content": [
    { "type": "text", "text": "Prune apple trees in late winter." },
    { "type": "text", "text": "Note: written for the northern growing region." }
  ],
  "citations": { "enabled": true }
}
```

Placed this way, the request is valid, and the remark becomes citable like any other block of the guide. Claude can therefore point to it when it qualifies its advice.